The algorithmic-art skill in Anthropic's anthropics/skills repository sets out a creative process that runs from user request to algorithmic philosophy to implementation. An algorithmic philosophy is a computational aesthetic movement that is later expressed through code. Claude follows five steps:

1. Interpret the user's intent and the aesthetic being sought.
2. Create an algorithmic philosophy of 4-6 paragraphs describing the computational approach.
3. Implement it in code by building the algorithm that expresses it.
4. Design appropriate parameters, deciding what should be tunable.
5. Build matching UI controls, such as sliders and inputs.